A dental-supply distributor is leaving Viktor's sales-email platform, and he wants to disconnect its Claude Console organization from his side rather than wait for the distributor to do it.

Linked billing (beta), where Anthropic bills linked customers for the requests a platform runs for them, gives the platform two ways to unlink. An Admin in Viktor's organization can do it on the User profiles page in the Claude Console. The customer gets no email in that case, so Viktor must tell the distributor himself. He can also unlink from his back end, and then Anthropic usually emails the customer. For routine upkeep, the User Profiles API lets him create, list, and update customer profiles, the records that his platform keeps for each paying customer organization.